**How do I tell which kind of event I got in a raw Claude stream?**

*I'm reading the HTTP response directly, no SDK. Should I switch on the `event:` line or on something inside the JSON?*

Either works, because the type appears in both places. Every server-sent event (SSE) in a Claude Messages API stream has an SSE event name, such as `event: message_stop`, plus JSON data whose `type` field matches that name. Here is a text delta:

```sse
event: content_block_delta
data: {"type": "content_block_delta","index": 0,"delta": {"type": "text_delta", "text": "ello frien"}}
```

The name `content_block_delta` shows up on the `event:` line and again as the top-level `type`. If your SSE library hands you only the data payload, you can dispatch on that top-level `type` field.